**`fallbacks` and the async tool support check**

`fallbacks` names the models that the Claude Messages API can switch to in server-side fallback. A request that uses async tools, meaning that it has the wait tool, a running result (a call is still in progress), or a late result (sent after a call's first result), puts a condition on that list. Every listed model has to support async tools, and otherwise the API answers with a 400 error. The condition isn't limited to the list: a model that your application falls back to on the client side must support async tools too.